**Same key in my home settings and my repo's settings, with different values. Which one does Claude Code use?**

The repo's value wins, because Claude Code takes the value from the highest level that sets the key, and user settings are the lowest. From highest to lowest, the order is:

1. Managed settings, deployed by your organization
2. Command line: `--settings <file-or-json>`, for one session only
3. Project local: `.claude/settings.local.json`
4. Shared project: `.claude/settings.json`
5. User: `~/.claude/settings.json`

To get your own value back in that project, set the key in `.claude/settings.local.json`, which outranks the shared project file. List keys such as `permissions.allow` work differently, since Claude Code combines most lists across files. A few security-sensitive keys also honor a stricter lower-level value over a managed one.